REVIEW.md in anthropic-sdk-typescript sets two naming requirements for hand-written code, and a breach of either is reported as Important. A multi-word value in a hand-written string literal union must be `snake_case`, other than `x-stainless-helper` tags, unions of method names and names an outside standard sets. A public `AbortSignal` parameter or option must be named `signal`.